**Q: Our numbers on things like patch time and rebuild time are going to look bad. My instinct is to improve them quietly before showing the board anything. Is that the smarter play?**

Anthropic Cybersecurity Lead Michael Moore advises the opposite. In "Seven security projects for defenders to start now" (December 18, 2026), he tells security teams to measure where they stand today on the metrics for his seven projects, even if they won't like the numbers, and to share the results with leadership and the board. His reasoning is about funding: "Your own baseline is usually the most useful evidence in a budget request." The seven projects are observability, estate map, resilience, patching, security review, incident response, and post-quantum cryptography.